A town library's only developer deploys a book-recommendation helper with one Python script and a few environment variables. Adding a command-line sync tool to that routine seems like too much, yet the helper's Claude configuration must be created just once.

Claude Managed Agents (beta) allows a second route besides `ant apply`, the `ant` CLI command that syncs an agent from a file. A guarded setup script creates the agent, the saved config, only when no ID exists, then persists the returned ID in a config file, an environment variable or a secrets manager. Each patron request loads it and starts a session, meaning one run:

```python
import os

agent_id = os.environ["BOOK_AGENT_ID"]  # persisted after setup
session = client.beta.sessions.create(
    agent=agent_id, **other_session_fields
)
```

The request handler contains no `agents.create()` call, so orphaned agents do not pile up.